Callers to a bike shop's voice assistant mostly ask about opening hours and repair prices. The assistant runs on Claude Sonnet 5.5 (`claude-sonnet-5-5`), and the developer wants it to answer without deliberating first. She tried `thinking: {"type": "disabled"}` and got a 400 error.

Claude Sonnet 5.5 rejects `disabled`. It uses adaptive thinking by default, meaning Claude chooses when and how much to think, and its way to turn off up-front thinking (the thinking that comes ahead of the response) is the `between_tools` type. These Messages API fields do it:

```json
"thinking": {"type": "between_tools"},
"output_config": {"effort": "medium"}
```

Two conditions apply. The request is sent at `high` effort or below, which leaves `low`, `medium`, and `high`. And `between_tools` takes no other field, so the `thinking` object holds `type` alone, without `display` or `budget_tokens`.